Kwame writes SDK code for the Model Context Protocol (MCP) and hopes to earn merge rights someday. He has been invited to help keep the chat spaces civil. He worries that accepting would take him off the engineering route, and also that declining might block his promotion.

Neither worry holds under SEP-2148, MCP Contributor Ladder (created 2026-01-15, status Final, kept as a historical record). Community Moderator, the role focused on moderation and Code of Conduct enforcement, is a parallel track and not a prerequisite for technical advancement. Kwame can decline and still pursue Maintainer status. He can also accept and keep going, because moderators may hold other roles, such as Member or Maintainer, at the same time. Moderator experience is valued for advancement to any role, particularly where community judgment is important.